Choosing a context strategy for a long-running agent on the Claude API starts with the problem being solved. If stale turns are cluttering the current session, pruning them calls for context editing. If the session is nearing the context limit, summarizing it calls for compaction. If state has to outlast the session, the answer is memory. The choice is not exclusive, and combining all three is common in such agents.